# Decision guide: which SDK helper should serve a self-hosted environment?

A `self_hosted` environment in Claude Managed Agents (beta) has a queue of work items, each representing a session whose tools run on your infrastructure. The Python, TypeScript and Go SDKs offer three helpers for serving it.

**You want everything handled.** Use `EnvironmentWorker`, which covers polling, setup and tool runs end to end and suits most cases. It manages the `AgentToolContext` and toolset for you. Its `tools` option (Go: `ToolsFunc`) takes a factory that receives the session's `AgentToolContext` and returns the tool list. The default is the standard agent toolset. A custom factory has to return every tool the agent can call, since the worker answers no others.

**You want to decide how each session is handled.** Use `work.poller()` (TypeScript: `new WorkPoller()`; Go: `environments.NewWorkPoller()`). It polls the queue and gives you each claimed session, so you can launch a sandbox rather than run tools in process.

**The work is already claimed and only the tools need running.** Use `client.beta.sessions.events.tool_runner()` (TypeScript: `client.beta.sessions.events.toolRunner()`; Go: `client.Beta.Sessions.Events.NewToolRunner()`), which takes a session ID and a tool list.

Choosing `EnvironmentWorker` leaves one more choice, between two methods:

- `run()` (Go: `Run()`) keeps going indefinitely and picks up sessions as they arrive.
- `handle_item()` (TypeScript: `handleItem()`; Go: `HandleItem()`) serves a single item that a poller has claimed, whether `ant beta:worker poll --on-work` or your own code. It returns when the worker finishes with that session.

`handle_item()` takes four optional identifiers, and any omitted one is read from its matching `ANTHROPIC_*` environment variable:

| Python | TypeScript | Go |
| --- | --- | --- |
| `work_id` | `workId` | `WorkID` |
| `session_id` | `sessionId` | `SessionID` |
| `environment_id` | `environmentId` | `EnvironmentID` |
| `work_secret` | `workSecret` | `WorkSecret` |